Reviewing a pull request, a team lead sees a colleague replace the message handling in their Zoom Windows app with a plain sleep and call the old code unnecessary. The Zoom plugin's Windows message loop guide says otherwise: processing Windows messages while waiting for SDK callbacks "is not optional", and the SDK will not work without it. Callbacks travel through the application's message queue and are never delivered unless that queue is pumped. The guide also advises testing callbacks to verify the loop works, for example with a log line:

```cpp
void onAuthenticationReturn(AuthResult ret) {
    std::cout << "CALLBACK FIRED!" << std::endl;  // Does this ever print?
}
```

If "CALLBACK FIRED!" never prints, the app is not processing messages.